**Annotated listing: a Python chat call that caches itself**

The listing below uses the Anthropic Python SDK and Claude Opus 5.6. It enables automatic prompt caching, in which the API chooses the cache breakpoint (the last position of the cached prefix).

```python
client = anthropic.Anthropic()

response = client.messages.create(
    model="claude-opus-5-6",
    max_tokens=1024,
    cache_control={"type": "ephemeral"},  # note 1
    system="You are a helpful assistant that remembers our conversation.",
    messages=[  # note 2
        {"role": "user", "content": "My name is Alex. I work on machine learning."},
        {
            "role": "assistant",
            "content": "Nice to meet you, Alex! How can I help with your ML work today?",
        },
        {"role": "user", "content": "What did I say I work on?"},
    ],
)
print(response.usage.model_dump_json())  # note 3
```

**Note 1.** This argument sits beside `model` and `max_tokens`, and it is the only caching setting. With no `ttl`, entries live for 5 minutes and writes are billed at 1.25 times the base input token price. Passing `{"type": "ephemeral", "ttl": "1h"}` extends the lifetime to one hour and raises writes to 2 times the base price.

**Note 2.** None of the messages carries a marker, now or later. Append Claude's reply and Alex's next question, then call again: the system prompt through "What did I say I work on?" is read from cache, and just the two appended messages are written. The breakpoint advances to the last cacheable block on each request.

**Note 3.** Printing the usage is worthwhile because a successful call is no evidence of caching. An ineligible last block makes the system step backward silently to the closest eligible one, and when none exists, the request goes uncached. Minimum token thresholds also apply to automatic caching, which matters for a prompt as short as this one.